Sending the whole history with every request of a multi-turn chat can be avoided in the Anthropic Python SDK by holding the conversation server-side, so that a request needs just the messages that are new. This beta feature is called a message thread. You set one up with the arguments you would give `create()`, passed to `client.beta.messages.thread(...)`, and that setup call makes no request before the first turn.

```python
thread = client.beta.messages.thread(model="claude-sonnet-5-6", max_tokens=1024)
reply = thread.send({"role": "user", "content": "Hello"})  # first turn
```

`client` is an `Anthropic` client instance.